Out of habit, the developer of a concert-ticket kiosk assistant copies a cloud region name, `us-east-1`, from his infrastructure config. He wants the assistant's model requests served from the US and is looking for a place to paste it.

In Claude Managed Agents (beta), the setting he needs is `inference_geo` in the `model` config object. It pins the geography that serves the agent's model requests, and it accepts two values: `"us"` and `"global"`. His region name is not one of them.

In Python, he passes this `model` value to `client.beta.agents.create`:

```python
model={"id": "claude-opus-5-6", "inference_geo": "us"}
```

The field also takes effect for one session at a time. When a session is created with `agent` of type `agent_with_overrides`, an `inference_geo` inside its `model` override is applied. Such an override should restate `effort` too, since omitting it means the model's default effort level.